`/wiki/mcp` and `/p/<key>/mcp` are the two MCP paths on the event server of Agent Battle, the workshop demo in anthropics/cwc-workshops where a Claude Managed Agents agent drives a local Minecraft bot. The first is a Minecraft-wiki MCP server, which the event server's README calls "the opt-in participant lever". The second is a bot MCP endpoint that exists per participant, and its traffic is relayed over the WebSocket connection that the participant's bot opens outbound to the server.